Two admins at a chain of climbing gyms compare notes on enrolling their internal route-setting assistant, which runs on Claude Platform on AWS. One was asked in Anthropic's Verification Portal about health information. The other never saw such a question and wonders whether she can ignore it.

She can't. Access to Enterprise Frontier Safeguards (EFS), a beta, needs Anthropic's record that the organization doesn't process protected health information (PHI), and there are two ways to add it. When the Verification Portal asks about PHI, follow its prompts. When it doesn't ask, request that the Anthropic account team add the record. Either way, the record rules out HIPAA readiness for that organization. Companies with both a Business Associate Agreement and Legacy Zero Data Retention shouldn't confirm this for their current organization and should use EFS in a new one.